`put-account-data-retention` is a subcommand of `aws bedrock` in the AWS CLI. It takes `--mode` and `--region`, and it sets the retention mode for the account in the Region given. An Enterprise Frontier Safeguards (EFS) platform runs it with `--mode aws_review` so that it can serve Claude Fable models or Claude Opus 5.6 on Amazon Bedrock to end customers who don't use EFS:

```bash
aws bedrock put-account-data-retention --mode aws_review --region us-east-1
```

One run covers `us-east-1` only. Each additional Region in use needs its own run with a different `--region` value.